**Q: I figured every data source and tool needs its own custom way of talking to an AI model. Has anyone fixed that?**

Model Context Protocol (MCP) addresses it. MCP is an open protocol that standardizes how applications provide context to large language models. It is likened to a USB-C port for AI applications, because it offers one unified way to connect AI models to different data sources and tools. AI systems that use MCP can access external resources in a standardized manner and maintain consistent context across interactions. On the Claude API, a beta feature called the MCP connector lets you connect to MCP servers directly from the Messages API.